Web search and fetch are built-in tools of Claude Managed Agents, the beta agent harness from Anthropic that runs in managed infrastructure. Search lets Claude query the web, and fetch retrieves content from URLs. Domain restriction is an optional setting for these tools, and it takes one of two forms: an allowlist of domains that Claude may use, or a blocklist of domains that it may not.